SDK-set headers, the ones that the `anthropic` Python SDK 1.x adds on its own, are merged under the same case-insensitive rule as custom headers. A later entry with the same name replaces the SDK's value, however that name is capitalized, whether it arrives through `default_headers`, `extra_headers`, `with_options(default_headers=...)` or `ANTHROPIC_CUSTOM_HEADERS`. Removal follows suit: `omit` drops a header using the same matching, which ignores case.